`cma-with-egress` runs before the worker starts and directs the session's tools to the egress gateway, when the self-hosted Claude Managed Agents server runs one. A custom sandbox image gets it from the release archive's `image-build/with-egress.sh`, which is copied to `/usr/local/bin/cma-with-egress` and made executable. In a Dockerfile whose build context is the archive, that looks like this:

```dockerfile
COPY image-build/with-egress.sh /usr/local/bin/cma-with-egress
RUN chmod +x /usr/local/bin/cma-with-egress
```